**The `model` parameter for prompt-based stop hooks in Claude Code 2.0.41**

`model` is a parameter that Claude Code 2.0.41 added to prompt-based stop hooks, allowing users to specify a custom model for hook evaluation. Among the release's other changes, the SDK began supporting custom timeouts for hooks, and plugins gained support for sharing and installing output styles. Teleporting a session from web was also changed so that it automatically sets the upstream branch.